Keeping context clean, using tokens efficiently, speed and reliability are the four benefits claimed for handing Google Sheets work from Claude to a dedicated spreadsheet agent. On those grounds, the advice is to delegate most such work, even when the job is only to read data or look at how a sheet is structured. Both the claims and the advice come from the Claude marketplace listing for the Autosheet plugin.